The Plugins API is available to Claude Enterprise organizations only. Claude Platform (Claude Console) organizations cannot use it, and neither can organizations with HIPAA readiness enabled. The restriction covers its endpoints, such as Update Plugin (`POST /v1/organizations/plugins/{plugin_id}`), which changes and pins the stored version of an organization-owned Plugin that is served to members.